`server.registerResource()` is the call that the Node/TypeScript MCP server guide in the mcp-builder skill (Anthropic's anthropics/skills repository) uses to expose data as a resource, meaning data that a client reaches by URI. The guide covers v1 of the TypeScript SDK, `@modelcontextprotocol/sdk`, and is meant only for projects that already depend on v1. In its example, the first argument is a config with `uri`, `name`, `description` and `mimeType`, and the second is an async handler that receives the URI.

```typescript
server.registerResource(
  {
    uri: "file://documents/{name}",
    name: "Document Resource",
    description: "Access documents by name",
    mimeType: "text/plain"
  },
  async (uri: string) => {
    // load and return the document
  }
);
```